A grant writer wants to know how a generated proposal gets checked before it reaches her team. Anthropic's docx skill tells Claude to render a finished `.docx` and look at it, using script paths relative to the skill's directory:

```bash
zip -d output.docx '*/' >/dev/null || true
python scripts/office/soffice.py --headless --convert-to pdf output.docx
pdftoppm -jpeg -r 100 output.pdf page
ls page-*.jpg
```

The first command drops the ZIP's folder entries, because Word has refused a file that has them when opened through a cloud co-editing service. The second converts the document to PDF, and the third turns each page into a JPEG, which Claude then reads. `pdftoppm` zero-pads page numbers to the width of the page count, so a twelve-page proposal yields `page-01.jpg` through `page-12.jpg`.